A drone-survey company is setting up an agent on Managed Agents to draft inspection reports. Its terminology guide and report templates are written up as reusable folders, and the developer is deciding how the agent should receive them.

Agent Skills are the matching feature: filesystem-based packages, each with a `SKILL.md` file and optional resources such as scripts and templates. Managed Agents accepts them in two ways. The developer can attach them in the agent's `skills` array, which makes them part of the agent's configuration. Alternatively, a GitHub repository can be mounted on the session, and the Skills load from that repository. The Messages API works differently, using `container.skills` plus the code execution tool. Skills in Managed Agents are available with all models on the Claude API, Claude Platform on AWS and Claude Models on Google Cloud (Anthropic managed).